**Knowing that a one-tool exchange with Claude has finished**

Natural language for the user, instead of a tool call, is what `claude-opus-5-6` returns in Anthropic's single-call calendar example once the `tool_result` has been sent: a confirmation of the sync with Alice and Bob. To get the string in Python, pick the text block out of the second response, here named `followup`:

```python
answer = next(block for block in followup.content if block.type == "text").text
```

The Messages API marks this response by changing `stop_reason` from `"tool_use"` to `"end_turn"`.